# Operator briefing: halting and recovering sessions in openshell-policy

This briefing covers `agentpolicy`, the command-line tool of the `openshell-policy/` demo in anthropics/claude-quickstarts. A dispatcher there serves Managed Agents sessions in NVIDIA OpenShell sandboxes whose policy must prove inside a signed ceiling.

**Configuration.** Run the tool from `openshell-policy/` or set `AGENTPOLICY_CONFIG`, which the make targets point at `state/demo/agentpolicy.yaml`. Otherwise it exits 2 with `no config at ...`, because defaults would read and write a ledger that no dispatcher uses.

**Stopping.** The dispatcher refuses any session that an `agentpolicy stop` covers. The message `THE STOP IS NOT RECORDED` means the ledger could not be written, for example on a full disk. The sandboxes were halted, yet the dispatcher would serve those sessions again, so fix the disk and repeat the same stop.

**Resuming.** `agentpolicy resume` with the matching scope lifts the stop, frees the work item left `stopping`, and interrupts the session so its next message runs. It needs API credentials to look for stuck work items. A sandbox that a stop locked down, or that no longer proves inside the ceiling, is replaced with a freshly proved policy and an empty `/workspace`.

**No verdict.** When `verify-sandbox` gets none, it keeps the sandbox and runs nothing. For `error` or `inconclusive`, `openshell-prover` is missing or timed out. For `unsupported`, an unprovable rule is present, most often approved by hand: remove it with `openshell policy update` or delete the sandbox, losing `/workspace`, then run `agentpolicy resume --session sesn_...`.

**Pending rules.** Reject proposals pending as `unenforced_rule` or `unproven` (a `protocol` without `enforcement: enforce`, `tls: skip`, or `allowed_ips`) with `openshell rule reject` and a reason. Approval as is costs the sandbox its worker at the next work item.

**Blocked Macs.** Where endpoint security blocks OpenShell's binaries, the gateway runs in a container and the rest through `scripts/ops`. Stop, resume, `make demo` and `make reviewer` then take `OPS_ANT_PROFILE=1`; `make dispatcher` never does.